**A Bundle of ours is attached to a project. Can I at least delete things from it with the Claude Tag API?**

Credentials only. An attachment to a project, like one to an Enterprise Grid as a whole, is unsupported by the Claude Tag API (beta, Claude Enterprise only). For such a Bundle, deleting a credential is the single content change that the API allows. Deletions in general aren't exempt: removing a domain entry returns `400` with `bundle_attachment_not_supported`, and so does any change to the Bundle's instructions, repositories, or plugins, or adding or updating a credential. For those edits, ask an organization owner or a Claude Tag admin to make them in claude.ai.